Priya, a mobile developer, has Claude Code refactoring her networking layer on her desktop while she watches from a laptop browser. Halfway through, she wonders whether a different caching approach would be better, but she doesn't want to stop the work already in progress.

Her session runs through Remote Control, the Claude Code feature that links claude.ai/code or the Claude app to a session on her own machine. Remote Control sessions can be forked. She opens the session at claude.ai/code and selects **Fork** in the session's menu, or she forks from an earlier message in the transcript to branch from that moment. The fork shows up as a new entry in her session list and carries the conversation on from that point, while the original keeps running. Her machine needs Claude Code v2.1.277 or later for this to work.